Who wrote a note, and who scrubbed that snapshot afterward? A Claude Managed Agents memory store (public beta) answers both from the same memory version, the immutable record made at each mutation. The author stays visible in `created_by`, whose `type` is `session_actor`, `api_actor` or `user_actor`, because redaction clears only `content`, `content_sha256`, `content_size_bytes` and `path`. The later scrubbing is documented by two fields that appear after redaction: `redacted_by` for the party responsible and `redacted_at` for the time.